**I tend to fix forward. When a new Agent Skill version turns out to be bad in production, why not patch it and upload another one?**

A patch is itself an update, and every update to an Agent Skill requires a full security review and a run of the full evaluation suite before promotion. Production would be left on the failing version during that work. The recommended plan is a rollback: when a new version fails evaluations in production, revert immediately to the last known-good version. That only works if the older version is still available, so keep the previous version as a fallback after each new one ships. Once production is back on the good version, the fix can go through the usual gates.